Will a schema-constrained request on Claude Opus 5 end up on a model later than Claude 5.5 without anyone asking for it? Two Claude API mechanisms might seem able to cause that, and neither does when a structured outputs schema is present. One is the use of an alias for the model. The other is the default value for server-side fallback:

```json
{ "fallbacks": "default" }
```

This holds for every model numbered 5.5 or lower and for Claude Mythos Preview. Only an explicitly named later model changes the outcome.